Some tasks can go to separate agents because one piece does not depend on another's context. An agent studying Asian market trends shares no context with one studying European trends. Frontend and backend agents can work at the same time once a well-defined API contract exists. An agent that just runs tests and reports what happened has no need for implementation context. Anthropic's January 2026 article "Building multi-agent systems: When and how to use them" lists these as its effective decomposition boundaries: independent research paths, separate components with clean interfaces, and blackbox verification.